**What's a simple way to throttle Zoom Video SDK command sends in C++?**

Enforce a minimum gap between sends. The Windows example in the Zoom plugin of Anthropic's knowledge-work-plugins repository has a `RateLimitedSender` class that stays under the command channel's 60 messages/second limit with a 17 ms interval, roughly 60 per second. `SendWithRateLimit` measures the time since the previous send using `std::chrono::steady_clock`, sleeps for the remainder if under 17 ms have passed, updates `m_lastSend`, and then broadcasts through `CommandHandler`, the example's channel wrapper.

```cpp
class RateLimitedSender {
    std::chrono::steady_clock::time_point m_lastSend;
    static const int MIN_INTERVAL_MS = 17;  // ~60/sec
    
public:
    bool SendWithRateLimit(CommandHandler* handler, const std::wstring& cmd) {
        auto now = std::chrono::steady_clock::now();
        auto elapsed = std::chrono::duration_cast<std::chrono::milliseconds>(
            now - m_lastSend).count();
        
        if (elapsed < MIN_INTERVAL_MS) {
            std::this_thread::sleep_for(
                std::chrono::milliseconds(MIN_INTERVAL_MS - elapsed));
        }
        
        m_lastSend = std::chrono::steady_clock::now();
        return handler->SendToAll(cmd);
    }
};
```